For hard sourdough troubleshooting questions, a baking-school app on Claude Opus 4.6 grants the model a fixed token allowance for reasoning, while its lighter tip generator adjusts randomness settings. The developer wants similar control on Claude Fable 5.2.

Code from Claude Opus 4.6 or earlier removes all of these before migrating:

```text
thinking: {type: "enabled", budget_tokens: N}
temperature
top_p
top_k
```

The fixed allowance is manual extended thinking, and Claude Fable 5.2 answers it with a 400 error. Adaptive thinking is always on for that model, which decides when and how much to think. The replacement control is the effort parameter, which sets how deeply it thinks. Claude Fable 5.2 supports all five effort levels and defaults to `high`, so the developer chooses a level for each of the two workloads.